**Q: Compliance deadline for the amended COPPA rule, per the privacy-legal plugin's watch list?**

April 22, 2026. The Privacy Currency Watch in the privacy-legal plugin of Anthropic's claude-for-legal repository, verified in May 2026, gives that date as the compliance deadline for the 2025 Amendments to COPPA, the Children's Online Privacy Protection Rule at 16 CFR Part 312. The file warns that a plugin that knows only pre-2025 COPPA "looks competent while being stale." It directs readers to verify current status on the FTC's COPPA rule page at https://www.ftc.gov/legal-library/browse/rules/childrens-online-privacy-protection-rule-coppa before relying on the date or on any of the amended obligations.